The Claude plugin directory can be browsed from the plugins page at claude.ai/customize/plugins. In chat it is available on Free, Pro, Max, Ultra, Team, and Enterprise plans, and in Cowork it is available on paid plans. On Team and Enterprise plans, an Owner can remove the directory as a source for the organization. Claude Code v2.1.287 and later offers `/plugin directory` for browsing it.